To clear a backlog, an engineer at a museum-shop inventory vendor drafts a loop that flags every active client as qualified, reasoning that Anthropic will sort out the wrong ones.

The flag carries more weight than that. Marking a customer's user profile as eligible for Enterprise Frontier Safeguards (EFS) tells Anthropic two things: the platform established that customer's eligibility in the way the EFS terms require, and the platform holds the required records. Anthropic might audit those records.

The loop is replaced with a check for each client. The vendor confirms a direct agreement, applies any criteria Anthropic approved in writing, and matches the client against the eligibility list. It marks only the clients whose eligibility it established and whose records it holds. This applies whether the mark is made through the Claude API or with **EFS eligible** in the Claude Console.